An existing eval runner for a Claude app may write results whose shape differs from what the claude-api skill's report builders expect. A custom adapter is one answer, but that option belongs to the full report viewer (`build-report.mjs`), which is not extracted with the skill and is usually absent. To find out which fields the results should carry, consult the skill's field reference, found at `shared/evals/report/SCHEMA.md`.